**Q: My export has countries typed three different ways, dollar signs in the number cells and dates all over the place. Would clean-data-xls count those as problems?**

All three match its definitions. The clean-data-xls skill in Anthropic's anthropics/financial-services repository treats inconsistent casing in categorical columns, such as `usa` / `USA` / `Usa`, as a casing issue. Numeric values stored as text, or stray `$`, `,` or `%` characters in number cells, fall under number-as-text. Date issues are mixed formats within one column, for instance `3/8/26`, `2026-03-08` and `March 8 2026` appearing together. The skill also has Claude check whitespace, which it defines as leading spaces, trailing spaces and double spaces.